Adding a new contact or updating a deal record can be requested from a Claude chat when the data lives in Zoho CRM, HighLevel, Follow Up Boss, Pipedrive, Salesforce or HubSpot. These six CRM products make up the "Leads and CRM" job, one of the categories of immediate actions offered by the Zapier connector in the Claude marketplace.